**Save the logs: limits on the engineer's first step**

Save the logs is the step that opens the engineer's part of a Claude Enterprise MCP tunnel compromise response. It has a ceiling of 1 minute. Output goes to `~/tunnel-logs.txt`, and each further install or project gets a different file name. The files can hold sensitive data, and each is copied to a safe system, but copying must not hold up the next step, stopping the stack. Files that were not copied in time are copied after the stop.